Informational, navigational, commercial and transactional are the four categories used to label the search intent behind a keyword during an SEO (search engine optimization) audit. Each keyword opportunity gets one of these labels alongside its ratings for search volume and difficulty. The scheme is called intent classification, and it belongs to the `/seo-audit` skill in the Marketing plugin of Anthropic's anthropics/knowledge-work-plugins repository.